Every junior lawyer on a supervising partner's team reviews nondisclosure agreements a little differently, and their briefs arrive with mismatched citation styles. He wants one method applied every time. Skills address this in Claude: they are reusable, encoded workflows that teach Claude how to complete specific tasks in a repeatable way. Anthropic's legal industry guide says skills are best used for work that follows a standard format, and both of his problems appear among its examples. An NDA review skill captures the firm's playbook and fallback positions, while a citation skill enforces Bluebook or local format. The guide calls skills valuable in legal work because "consistency, oversight and accuracy are not optional" there.